**Strip-and-retry where preserved-thinking controls are missing**

Strip-and-retry is the recovery for a 400 caused by Claude's preserved-thinking check on a platform that does not offer the check's controls. The check, used by models such as Claude Fable 5.2, requires each thinking block to match the conversation that produced it. The app strips thinking and retries the request, and the strip is recorded and persisted. On such a platform the opt-in test with `drop_block`, the setting that drops failing blocks, does not apply. Read a platform's own documentation before assuming that it offers the controls.